**Covering a request that the customer can't be billed for**

When the Claude API won't bill a customer and you would rather absorb the cost than leave them unanswered, check one restriction first: an organization limited by Anthropic to billing customers can't pay for requests itself. Otherwise, send the request a second time as your operator service account, setting aside the customer's access token. Include the beta header `user-profiles-billing-2026-10-01`, which `billing_policy` requires in Claude Platform OAuth linked billing (beta). The setting that makes you the payer is `bill_to: "self"` in `billing_policy`.